**Our calendar reminder for the tunnel CA is set for a week before it expires. We supplied the CA and key ourselves. Good enough?**

Move that reminder up by about three months. In a Claude Enterprise MCP tunnel, the setup component issues each server certificate for 90 days, and it refuses a certificate authority (CA) that expires sooner than that. A week before expiry, setup would already be refusing your CA. The real deadline for a CA that you supplied with its key (`caSecret` on Helm, `--ca-dir` on Docker Compose) is earlier: finish the replacement while more than 90 days remain. The tunnel stack doesn't renew the CA for you, and requests fail once it expires.